Two links with different signatures can be the same file to the Claude API, and one unchanging link can be two different files. On Claude models with preserved thinking, a contract PDF re-signed after its link expired is fine, because the download is identical. A chart overwritten at a stable address is not, because the fetched content differs and the thinking after it can become invalid, with a possible 400 error. The comparison behind both outcomes is the prefix check, which looks at fetched bytes for files sent by URL.